`phone:read:list_peering_numbers` is the granular OAuth scope for the two listing endpoints in the Provider Exchange group of Zoom Phone. The Zoom plugin's `granular-scopes.md` reference, in anthropics/knowledge-work-plugins, assigns it to both "List carrier peering phone numbers" and "List peering phone numbers". It has two forms, and neither endpoint lists a version without a suffix:

```
phone:read:list_peering_numbers:admin
phone:read:list_peering_numbers:master
```